**I want to track everything that happens around a Zoom meeting, from scheduling to people sharing their screens. Which webhook events cover that?**

The webhooks reference of the partner-built Zoom plugin, in Anthropic's knowledge-work-plugins repository, lists nine meeting events.

Five follow the meeting's lifecycle. `meeting.created` fires when a meeting is scheduled, `meeting.updated` when its settings change and `meeting.deleted` when it is deleted. `meeting.started` and `meeting.ended` mark the meeting beginning and ending.

Two concern attendance: `meeting.participant_joined` fires when a participant joins, and `meeting.participant_left` fires when one leaves. Screen sharing has its own pair, with `meeting.sharing_started` when a share begins and `meeting.sharing_ended` when it ends.